# Reference: Tool Names in the Keel Plugin for Claude

The Keel plugin appears in the Claude marketplace at claude.com/marketplace/plugins/keel under the line "Build & backtest Hyperliquid strategies." It is used to build systematic trading strategies for Hyperliquid crypto perpetual futures (perps) and to backtest them, meaning to test them against past market data. Each tool name in Keel's listing begins with the prefix `keel_`. This page groups several of them by the word that follows the prefix.

**Backtest tools.** There are five: `keel_backtest_compare`, `keel_backtest_positions`, `keel_backtest_run`, `keel_backtest_summarize` and `keel_backtest_watch`. Keel says users can backtest strategies and compare runs side by side.

**Library tools.** The three are `keel_library_fork`, `keel_library_get` and `keel_library_list`. The Keel library holds verified strategies from which a user can start.

**Live, sharing and app tools.** The listing names `keel_live_monitor`, `keel_share_create` and `keel_open_in_app`. Keel says users can see how the strategies they run in Keel are doing and can share a result by link. Strategies are started and stopped in the Keel web app.

**Status tools.** Three names end in "status": `keel_status`, `keel_plan_status` and `keel_ownership_status`.

**Remaining names in these groups.** The listing also includes `keel_doctor`, `keel_feedback` and `keel_help`.

Beyond the groups above, the plugin has tools whose names begin with `keel_strategy_` and `keel_components_`.